**Q: How can my MCP App tell that someone cancelled Claude's link confirmation?**

Check the result of the `ui/open-link` request, which is what an MCP App sends to ask Claude to open a URL. For a web URL, Claude shows the **Open external link** modal by default. Confirming opens the destination in a new tab. Dismissing the modal, on the web and in Claude Desktop, gives a result with `isError: true`.

Be careful about reading that flag as proof of a cancellation. On those same two platforms, Claude can also refuse the request without showing the modal while an approval request is waiting, and the result is the same `isError: true`.